Tool selection accuracy is one of the limitations of Claude's computer use tool, which provides desktop control through member tools such as `screenshot`, `left_click`, and `type`. On supported models such as Claude Opus 5.5, Claude might make mistakes or hallucinate when selecting tools, or take unexpected actions to solve a problem. Reliability might also be lower with niche applications or with multiple applications at once. Prompt the model carefully when the task is complex.